# Troubleshooting: a Plugins API request returns 409

The Plugins API manages plugins for Claude Enterprise organizations. It is not available to Claude Platform (Claude Console) organizations or to organizations with HIPAA readiness enabled. A `409` has several causes, so read `error.details.error_code` before you act.

**`plugin_name_taken`.** The marketplace already holds a plugin with the name you sent. `details.plugin_id` points at that plugin, and it might belong to someone else's work. Call `GET /v1/organizations/plugins/{plugin_id}` and read `created_by`, which is `null` when no creator is recorded. If this is the plugin you meant to update, upload a version to it. If it is not, or if the error has no `plugin_id`, upload under another name.

**`skill_name_taken`.** Here the clash involves a skill. The plugin is in the library marketplace, the marketplace that an organization's first upload creates, and one of its skills has the name of an organization skill. `details.skill_name` tells you which one. Retry with an upload or a version that has no skill of that name, or remove the organization skill in claude.ai.

**`scan_pending`.** The version's `content_scan` field reads `processing`. Retry once the scan finishes. The related code `scan_failed` arrives with a `400` and means that the scan blocks the version, so it cannot be served. Choosing another version is one way forward.

**A code you have never seen.** New codes might be added. Handle an unfamiliar code the way you handle its HTTP status, which in this case is a plain `409`: a name is taken, a scan is processing, or a conflicting upload is in progress.